During code review at a wedding-planning startup, a junior engineer objects to a change. The team's script for adjusting member roles in its Claude Console organization now uses a credential that expires quickly, and he would prefer one API key that never needs attention.

The reviewer explains the reasoning behind the Admin API's default. Changing a role with `POST /v1/organizations/users/{user_id}` is a sensitive action. Requests in that category can change who has access, weaken the organization's protections, or move its data. They are therefore sent with an access token that has the `org:admin` scope, and by default no type of API key can perform them. The token is short-lived, which limits the harm if it leaks.

An admin can turn on an exception for API keys, but then anyone who finds a leaked key can perform these actions too.